**We got approved for Claude nonprofit pricing a couple of weeks ago, but things got busy and nobody has signed up yet. I figured the approval just sits there until we're ready. Does it?**

Not indefinitely, because Claude nonprofit approval can expire. If there is no Claude account yet under the email address that was used for verification, you need to create one within 30 days of approval. Past that window, you have to apply again.

At a couple of weeks in, you still have time, so create the account with that exact email address now. Teams that are already on nonprofit pricing aren't affected by this 30-day rule.